A `tool_reference` object, such as `{"type": "tool_reference", "name": "run_code"}`, names one tool inside a `url_sources` filter on the Claude API's web fetch tool. The objects go in the filter's `tools` list:

```json
"url_sources": {
  "client_tool_results": {
    "type": "except",
    "tools": [{ "type": "tool_reference", "name": "run_code" }]
  }
}
```

Every name has to match a tool in the request's own `tools` array. Under `client_tool_results` the match must be a client tool, and under `server_tool_results` it must be a server tool, `web_search` or `web_fetch`. A mismatch makes the request fail with an error.